**Our weather tool got a new input field while conversations were live. How do I give Claude the updated schema in those chats?**

Define the tool in a `tool_addition` block of a system message, and send the beta header `inline-tools-2026-09-15`:

```json
{
  "role": "system",
  "content": [
    {
      "type": "tool_addition",
      "tool": {
        "type": "tool_definition",
        "definition": {
          "name": "get_weather",
          "description": "Get the current weather in a city.",
          "input_schema": {
            "type": "object",
            "properties": {
              "city": { "type": "string" },
              "units": { "type": "string" }
            },
            "required": ["city"]
          }
        }
      }
    }
  ]
}
```

Running conversations keep the `tools` array they already had. On Claude models with preserved thinking, editing that array can make later thinking invalid and bring a 400 error. New conversations can use the updated schema in `tools` from their first request.